**Self-test: edge cases in Claude Tag plugin management**

These questions cover Claude Tag Bundles, which load plugins into Claude's Slack sessions, and the Claude Tag API (beta, Claude Enterprise organizations only).

**1. A script reads a Bundle's plugins at 9:00. At 9:30 an admin adds a plugin in claude.ai. At 10:00 the script sends its 9:00 list plus one new ID. What becomes of the admin's plugin?**

It's removed. An update drops every plugin that the request leaves out, whenever it was added. Had the script sent an empty list, the Bundle would have lost all its plugins.

**2. A plugin is now limited to a small group of members. Has it stopped loading in Slack?**

Not necessarily. While a Bundle holds it, it can keep loading, and marking it `not_available` in its installation settings has the same gap.

**3. You listed every Bundle, read each one's plugins, and removed the plugin from all that held it. Is the job complete?**

No. That pass can overlook a plugin attached to all of Slack, to a Slack workspace, or to a Slack channel where an admin or a member added it. Remove those attachments in claude.ai. A session that's already running might keep the plugin even then.

**4. Three Bundles need the same Anthropic-published plugin, which the Plugins API doesn't list. How do you learn its ID, and how often?**

Once is enough. Pick one Bundle that should run the plugin and read its plugins. Add the plugin to it in claude.ai and read again; the ID that newly appears belongs to the plugin. That ID is also valid for the other two Bundles.